**Two engineers discuss a Claude agent that stops talking**

**Ines:** Our Python agent on the Claude API reads file after file, and the user watches an empty screen. Should I ask for a status line after every tool result?

**Tomas:** Count the steps that show nothing, and ask only once several have accumulated. Send the request as a turn-scoped system message, an instruction that holds until the next user message. The loop runs with the betas `thinking-display-updates-2026-08-18`, for progress updates, and `mid-conversation-system-clear-at-2026-08-21`.

**Ines:** Where in the loop does it go?

**Tomas:** At the end of an iteration. Append `response.content` as the assistant message, leave the loop if `stop_reason` isn't `"tool_use"`, and append the `tool_result` blocks as a user message. After that comes the check, where `REMINDER` is the text asking for an update:

```python
QUIET_LIMIT = 5
MAX_REMINDERS = 3

if quiet_steps >= QUIET_LIMIT and reminders < MAX_REMINDERS:
    messages.append(
        {"role": "system", "content": REMINDER, "clear_at": "next_user_message"}
    )
    quiet_steps = 0
    reminders += 1
```

**Ines:** Why limit it to three?

**Tomas:** If Claude stays quiet, two or three attempts is where you stop. On Claude Sonnet 5.5, frequent text following tool results can be read as a prompt injection.

**Ines:** Is there data that this works?

**Tomas:** In Anthropic's tests with Claude Opus 5.5, the reminder cut the share of coding tasks with a long silent stretch roughly in half. They measured no change in cost.